The value `2026-10-21` shows up as a header in Anthropic's example call for changing an organization member's role through the Claude API. That header carries a string and is not required by the beta Update User endpoint, `POST /v1/organizations/users/{user_id}`. Its name is `anthropic-version`, so the full header line in the request reads:

```
anthropic-version: 2026-10-21
```